**The Haiku Line, From Claude Haiku 3 to Claude Haiku 5.5**

Four Haiku models appear in Anthropic's catalog, two retired and two served. A retired model is no longer available.

Claude Haiku 3.5 (`claude-3-5-haiku-20241022`) was retired on Feb 19, 2026, the same day as Claude Sonnet 3.7 (`claude-3-7-sonnet-20250219`). Claude Haiku 3 (`claude-3-haiku-20240307`) outlasted it by two months and was retired on Apr 20, 2026. Claude Opus 3 (`claude-3-opus-20240229`) had gone earlier that year, on Jan 5, 2026. These dates hold for the Claude API, Claude Platform on AWS, Claude Models on Google Cloud (Anthropic managed) and Microsoft Foundry. Amazon Bedrock and Claude Models on Google Cloud (Google managed) decide their own timetables.

Claude Haiku 4.5 is the previous generation and can still be called. It has a context window of 200K tokens and writes at most 64K output tokens. Its thinking is manual extended thinking, set through `budget_tokens`, and it has no `effort` parameter.

Its successor, Claude Haiku 5.5, is the current Haiku. The context window grows to 1M tokens and max output to 128K. Pricing depends on prompt size, with rates given per MTok (million tokens):

| Prompt size | Input / output per MTok |
|---|---|
| 100K tokens or fewer | $0.10 / $0.50 |
| Above 100K tokens | $0.50 / $2.50 |

Claude Haiku 5.5 is built for speed and low cost. It suits latency-sensitive, high-volume jobs, with classification, routing, extraction and sub-agent tasks as typical examples.